A tutoring company's desktop app takes an instructor through back-to-back sessions all afternoon. Its maintainer, Aisha, stored the audio object during the first session and asks whether she can keep using it in the second. The Zoom plugin's guide to the Zoom Windows Meeting SDK advises against that. After joining or leaving a meeting, controllers should be fetched again, because pointers obtained earlier may be invalid. A controller is the object for one feature domain, such as `IMeetingAudioController` for audio.

Once the next meeting is joined and the `MEETING_STATUS_INMEETING` callback arrives, the app calls the getter afresh:

```cpp
IMeetingAudioController* audioCtrl = meetingService->GetMeetingAudioController();
if (audioCtrl) {
    audioCtrl->MuteAudio(0, true);
}
```

The null check stays in place because controllers return `nullptr` outside a meeting.